**When someone botches an SSO or email-link login, which linked org sees it in the Compliance API Activity Feed?**

The email address decides. Failed sign-ins are one of the groups that the Activity Feed copies from the parent organization to linked organizations, and two types fall in it: `sso_login_failed` and `magic_link_login_failed`. A copy goes to each linked organization of the member who holds the email address involved in the attempt.

For example, if the attempt used the address of a member who belongs to your Sales and Support organizations, both of those organizations receive a copy of the failure. A key restricted to either one can read that organization's copy. Keep in mind that activities from before December 2026 were never copied.